Pressing `ctrl+x` followed by `Tab` in Claude Code moves focus to the band above the prompt. Once a turn has ended, hitting `r` there, or Enter on the Replay button, brings up a step-by-step view of the files Claude edited. Typing `/replay` and pressing Enter is the alternative route to the same view. Both routes belong to Replay Theater, a mod (plugin with hooks) shared in the anthropics/claude-code-playground repository.